# How to work faster at the Claude Code prompt

A handful of keystrokes and typed characters each save a click many times a day in Claude Code.

| Input | Result |
| --- | --- |
| **Shift+Tab** | Cycles through the permission modes |
| **@**, then Tab | Autocompletes a file path |
| **/**, then pause | Shows every available command |
| **Ctrl+C** | Stops Claude mid-task |
| **Esc** twice | Opens the rewind menu |

Permission modes set how much Claude does before asking you, and the three used most are default, acceptEdits and plan. The rewind menu rolls the conversation back to an earlier point, including the file changes Claude made along the way.

## Refer to a file

Type `@` and press Tab to have Claude Code complete the file path for you.

## Find a command you didn't know about

Type `/` and wait, and the full command list appears. One entry to try early is `/plugin`. A skill is a reusable prompt that you run as a slash command, and skills get bundled and shared as plugins. The `/plugin` command lets you browse what is available and install in a single step. Look there before spending an hour on your own `/deploy` command, because someone may already have built it.

## Paste a picture

Claude Code can see images, including UI mockups, Figma exports, whiteboard photos and error dialogs. There are two ways to supply one:

1. Drag the screenshot directly into the terminal.
2. Copy it to the clipboard and press **Ctrl+V**.

Mac users should note the exception to their usual habit: the image paste shortcut on macOS is Ctrl+V, and Cmd+V is the wrong key.